Sample data that reads like an insurer's internal claims handbook appears in the Claude Cookbooks, the collection of code and guides that Anthropic keeps on GitHub as anthropics/claude-cookbooks. The company behind the handbook, Acme Insurance, is made up. Its document IDs, form numbers, dollar limits and thresholds serve as illustrations and should not be read as real insurance rules. The handbook is titled "Auto Claims Adjudication Manual", is marked as internal, and is stored at `cost_optimization/assets/policy_manual.md`.